**So I've been getting a Zoom meeting bot ready on a Linux box, and a teammate mentioned some little Zoom config file for audio. Where does it live, and what should be in it?**

Your teammate probably means `zoomus.conf`. The Meeting SDK Linux reference in the partner-built Zoom plugin (anthropics/knowledge-work-plugins) creates it at `~/.config/zoomus.conf` as the audio config for the app. It is two lines long: a `[General]` section header and the setting `system.audio.type=default`. The reference writes this file in two places. Its Ubuntu Dockerfile does so with `echo` commands, and its headless PulseAudio script, `setup-pulseaudio.sh`, does so with the heredoc shown here.

```bash
mkdir -p ~/.config
cat > ~/.config/zoomus.conf << EOF
[General]
system.audio.type=default
EOF
```